**`marketplace:read:app` and `marketplace:write:app` in Zoom's Manifest endpoints**

`marketplace:read:app` is the Zoom granular OAuth scope listed for two Marketplace Manifest endpoints: "Export an app manifest from an existing app" and "Validate an app manifest". Either endpoint also accepts `marketplace:read:app:admin`. The third Manifest endpoint, "Update an app by manifest", is paired with `marketplace:write:app` or `marketplace:write:app:admin`. This mapping appears in `skills/oauth/references/granular-scopes.md`, a reference file in the partner-built Zoom plugin for Claude in the anthropics/knowledge-work-plugins repository, which matches Zoom API endpoints to their scopes.